**Q: On Linux, do I have to download a new Claude Desktop package by hand for every release?**

Not anymore. Claude Desktop v1.19367.0 (2026-07-07) added automatic updates on Linux through the Anthropic apt repository. New versions arrive with the usual package upgrade command:

```
apt upgrade
```

They also arrive through unattended upgrades where those are enabled on the machine. The updates come by way of the Anthropic apt repository, so that repository is the channel involved. If unattended upgrades aren't enabled on your computer, running `apt upgrade` is how you receive a new Claude Desktop version.